**`built_in` and `custom` RBAC Roles**

`"built_in"` and `"custom"` are values of `source.type` on an RBAC Role in the Claude API's RBAC Roles API, available to Claude Enterprise organizations only. A `"built_in"` role is provisioned by Anthropic, and the organization's administrators can neither change nor delete it. A `"custom"` role can be changed and deleted by those administrators. Additional `type` values may be introduced, so these two should not be treated as the complete set.